**Q: I figured that once we have Enterprise Frontier Safeguards, we can use it for whatever traffic we like, customers included. True?**

That's not how it works. Enterprise Frontier Safeguards (EFS), currently in beta, is for your organization's internal use only. Offering it to your customers requires a specific approval of your company from Anthropic.

With that approval, one thing changes for Access Transparency, the feature that records Anthropic personnel access to the data it covers. Different Access Transparency rules apply, and they apply only in the organization that carries your customers' traffic. This holds on Claude Platform, on Claude Models on Google Cloud (Anthropic managed) and on Claude Platform on AWS. Your Anthropic account team can tell you which organizations and workspaces have Access Transparency.